Keeping a browser waiting for an entire upstream transcription response is the pattern to avoid in a hosted UI; wrapping the synchronous call in an async request with polling is preferred. File size alone does not settle the choice of mode either, since media that is larger or less predictable is better sent as an asynchronous batch job even if it fits under the formal fast-mode size limit. Both preferences concern Zoom AI Services Scribe and are stated in the `scribe` skill of the Zoom plugin for Claude.